**Mistakes Claude is told to avoid in prospect emails**

Fabricated case studies count as a serious problem rather than mere exaggeration, so Claude may cite only results the business owner really achieved. Compliments about a prospect's company are barred as openers, being the clearest giveaway. Empty "checking in" follow-ups and templates with a swapped-in company name passed off as personal are also ruled out. Drafting waits until the owner's voice is learned, and sending waits for explicit approval of the batch. Together these form the "what not to do" list of outreach-composer in Anthropic's small-business plugin.